**Skill selection in Claude Code**

A skill in Claude Code is a folder under `.claude/skills/` containing a `SKILL.md` file, and it loads on demand. To select one, Claude reads the name and description of every skill it has discovered and picks the one that fits the task. Only that chosen skill's full content enters the context window. In a monorepo where many directories define their own skills, the list of names and descriptions Claude chooses from can grow large.